Editors using a newsroom research assistant choose their Claude model from a dropdown. The developer wants to stop uploading the full chat on each turn and needs to know for which dropdown entries that will work.

The feature is message threads, a Messages API beta (header `message-threads-2026-08-12`) that keeps a conversation on the server for a short time. It supports these models:

- Fable: `claude-fable-5-2`, `claude-fable-5-1`, `claude-fable-5`
- Mythos: `claude-mythos-5-2`, `claude-mythos-5-1`, `claude-mythos-5`, `claude-mythos-preview`
- Opus: `claude-opus-5-6`, `claude-opus-5-5`, `claude-opus-5`, `claude-opus-4-8`, `claude-opus-4-7`, `claude-opus-4-6`, `claude-opus-4-5-20251101`
- Sonnet: `claude-sonnet-5-6`, `claude-sonnet-5-5`, `claude-sonnet-5`, `claude-sonnet-4-6`
- Haiku: `claude-haiku-5-5`, `claude-haiku-4-5-20251001`

The developer can compare each dropdown entry with these twenty IDs and add the `thread` parameter for the matches. Since `model` is a fixed field on a thread, the editor's choice has to be settled by the create request.